**Before I start on the Helm chart for Claude Platform MCP tunnels: is there one install path, or a choice to make up front?**

There are two, and the difference is who handles the credentials. With programmatic access, which is the recommended mode, the chart's setup component authenticates through Workload Identity Federation, fetches the tunnel token, generates a CA and server certificate, and registers the CA with Anthropic. The other mode is switched on by `setup.enabled: false`. There you get the tunnel token from the Claude Console, produce the certificates yourself, and hand both to the cluster as Kubernetes Secrets. Choose that second mode if you would rather not set up Workload Identity Federation. MCP tunnels on Claude Platform are in research preview, so request access first either way.